**Building a bounded inner tool loop with Anthropic's Python SDK**

An inner agent that returns one terse line needs a filtered tool list, a fresh `messages` list holding the task, and a turn cap. Each turn calls the Claude API, appends the assistant content, and either returns the text or answers every `tool_use` block with a `tool_result` carrying the matching `tool_use_id`. Below, `run_tool` stands for your executor.

```python
for turn in range(1, max_turns + 1):
    r = client.messages.create(
        model=model, max_tokens=512, tools=sub_tools, messages=messages,
        system="Use the tools, then answer the task in one terse line.",
    )
    messages.append({"role": "assistant", "content": r.content})
    calls = [b for b in r.content if b.type == "tool_use"]
    if not calls:
        return next((b.text for b in r.content if b.type == "text"), "").strip()
    messages.append({"role": "user", "content": [
        {"type": "tool_result", "tool_use_id": tu.id,
         "content": run_tool(tu.name, tu.input)} for tu in calls]})
```

The Claude Cookbook wraps this as `subagent(task, tool_names, *, model=HAIKU, max_turns=3)`, where `HAIKU` is a Haiku model string.